**Sample handoff note: a platform team briefs a customer's cloud engineer on EFS storage**

Hi Dana,

Here is what to expect when you create the Amazon S3 bucket for Enterprise Frontier Safeguards (EFS) with CloudFormation.

*Which file to run.* Use only the file from the **Connect storage** dialog box. Anthropic also publishes a copy of the template so that you can read each role's full policy, but that copy is for review and is not to be deployed.

*What the stack reports.* Four outputs describe the setup itself. `BucketName` is the bucket, `BucketRegion` is the region that the bucket and its key share, `KeyArn` is the KMS key that encrypts the bucket, and `TemplateVersion` is the file's version, `"2"`. Seven more give the ARN of each IAM role: `IngestRoleArn`, `ReadRoleArn`, `MaintenanceRoleArn`, `MediaErasureRoleArn`, `VerifyRoleArn`, `TranscriptsRoleArn` and `ReviewRoleArn`.

*What happens on "Test setup".* Anthropic uses the verify role for that test and for later checks. Among its permissions is read access to your bucket's settings, through actions that include `s3:GetBucketVersioning`, `s3:GetLifecycleConfiguration`, `s3:GetEncryptionConfiguration`, `s3:GetBucketPublicAccessBlock`, `s3:GetBucketPolicy`, `s3:GetBucketTagging` and `s3:GetIntelligentTieringConfiguration`. It may also list `inventory/*` and `safeguards-data/inventory/*`.

*How that role uses your key.* It has two KMS statements. The first, `EncryptAndDecryptThroughS3`, permits `kms:GenerateDataKey` and `kms:Decrypt` only when the call passes through S3 in the stack's region, which the policy writes as `kms:ViaService` = `s3.${AWS::Region}.${AWS::URLSuffix}`. The transcripts and review roles carry the same statement. The second is `kms:DescribeKey` on the stack's key, which the verify role holds without a `kms:ViaService` condition.

Best,
The platform team